Anyone implementing a Model Context Protocol (MCP) client or server should take requirements from the current specification, published at modelcontextprotocol.io/specification. The stateless design was modified after acceptance: client identity became optional request metadata, server identity moved to optional result metadata, and subscriptions gained a graceful completion result. The document describing the originally accepted design, SEP-2575 (created 2025-06-18, Final), is retained as a historical record and is not the authority on what the protocol requires today.